Hana maintains a help bot for an airport shuttle company. When Claude asks for the local weather and the local time in one reply, her Python code adds a separate message to the history for each answer.

The client pattern for parallel tool use in the Claude Messages API is different. Every `tool_use` block (one requested tool call) in the turn receives a matching `tool_result` block, and all of those results share the content list of one message with `"role": "user"`. With the Anthropic Python SDK, after appending Claude's reply as the assistant message, she builds a single message:

```python
MESSAGES.append({
    "role": "user",
    "content": [
        {
            "type": "tool_result",
            "tool_use_id": tool_call.id,
            "content": process_tool_call(tool_call.name, tool_call.input),
        }
        for tool_call in tool_calls
    ],
})
```

`tool_calls` lists the turn's `tool_use` blocks, and `process_tool_call` is her function that runs a tool. The pattern is the same for one call or several.